**What happens to the settings I don't mention when I change an agent's `multiagent` type?**

They take their defaults. In Claude Managed Agents (beta), changing the type from `coordinator` to `multiagent_20261001` replaces the entire block, so send the complete new block in a single `agents.update()` call. Watch the `workflows` member in particular: dynamic workflows (background runs of many agents) default to on, so omitting it gives the migrated agent a capability that `coordinator` never had. Spell out each member you care about. This Python value suits a team that wants workflows off:

```python
multiagent = {
    "type": "multiagent_20261001",
    "subagents": {
        "type": "enabled",
        "predefined_agents": [reviewer.id],
        "inline_agents": {"type": "disabled"},
    },
    "workflows": {"type": "disabled"},
}
```

Amazon Bedrock accepts only `coordinator`, so this move doesn't apply there.